**Raw transcripts or structured fields: the comparison Claap draws**

In its Claude marketplace listing, Claap sets its plugin against what it says most connectors do. Both sides of the comparison are Claap's own account.

*What Claude receives.* Most connectors, Claap says, pass Claude raw transcripts to wade through. Claap records calls, syncs emails and labels every customer signal into structured AI fields, and it presents this as handing Claude answers.

*How much context is covered.* The listing claims that the labelled fields let Claude reason over a team's full sales context rather than only a slice.

*How answers are produced.* The alternative Claap describes is an answer inferred from raw recordings and re-derived on every run. Its plugin's answers are read from the structured fields, which is the reason Claap gives for their coming back sourced and consistent.

*Adding to the structure.* The plugin also includes creation tools, most of them named for fields or views. Three concern fields: `create_company_field`, `create_deal_field` and `create_recording_field`. Four concern views: `create_company_view`, `create_contact_view`, `create_deal_view` and `create_recording_view`. Two more creation tools are `create_contact` and `create_admin_automation`.